**We generate the PDFs ourselves. What should the template look like?**

*Lucky position: I control the export pipeline, and the output goes to Claude for analysis. Design wants a decorative typeface.*

Push back on the typeface. The best practices for Claude's PDF support call for standard fonts, text that is clear and legible, and pages rotated to an upright orientation. Build those three into the template. Size is the other thing to plan for: split large PDFs into chunks when needed. A request allows 600 pages (100 when its context window is under 1M tokens), but dense documents with small fonts, complex tables or heavy graphics can fill the context window before that limit, so exporting by chapter is a practical option.